After installing Anthropic's Rust SDK for the Claude API with `cargo add anthropic`, a developer decides to write tests against a mock client. That capability sits behind a Cargo feature (an optional part of the crate) called `test-util`, and enabling it is one line:

```bash
cargo add anthropic --features test-util
```

The same shape works for the other features of this beta SDK, among them `admin`, `schemars` and `native-tls`. Written generally, the pattern is `cargo add anthropic --features <feature>`.